# Troubleshooting: a Claude Code plugin installs from the shell but fails from `/plugin`

**Symptom.** On a machine with no GitHub SSH key, `claude plugin install` succeeds in the shell and prints `SSH not configured, cloning via HTTPS`. Installing or updating through `/plugin` inside a Claude Code session fails.

**Cause.** The plugin's marketplace entry has a `github` source. The shell command can drop back to HTTPS by itself for that source type. Installs and updates started in a session have no such fallback.

**Fix.** Set this variable, and keep it in your setup instructions even when a shell test passes without it:

```bash
export CLAUDE_CODE_PLUGIN_PREFER_HTTPS=1
```

Users without a GitHub SSH key need it for `github` sources and for `git-subdir` sources written as `owner/repo`.

**Effect on adding the marketplace.** For a marketplace added as GitHub `owner/repo`, Claude Code normally probes with `ssh -T git@github.com`, picks SSH on success, and usually turns to HTTPS when the probe or SSH clone fails. The variable skips the probe and clones over HTTPS. Explicit addresses set their own protocol: `git@host:path.git` means SSH and `https://example.com/repo.git` means HTTPS.

**Still failing on a private repository?** An HTTPS clone works only with a credential that is already stored. Claude Code forbids the credential helper from prompting and doesn't run askpass programs, including one set in `GIT_ASKPASS`. Run `gh auth login` and then `gh auth setup-git` to store a GitHub credential.

**Preferring SSH instead?** The key must work without asking for a passphrase, as it does once loaded in `ssh-agent`, and the host must be listed in `known_hosts` beforehand.